**Lifting the prompt for one tool**

Event planners at Helen's agency are tired of confirming every calendar entry Claude creates. Helen is their Claude Team admin.

`outlook_create_event` is one of 11 Microsoft 365 connector tools for which Team and Enterprise users can't choose Always allow, the setting that lets Claude act without asking. An admin who sees a notice about these tools can set one to Always allow in Review write tools, in Review tool restrictions, or on the Tools tab. With several Microsoft 365 connectors, Helen must save it on each. A setting saved before November 9, 2026 must be saved again.

The limit then ends right away for that tool, and users can choose Always allow. A planner who chose it in the past may find that choice active immediately, so Claude can stop asking them. In organizations that have enabled HIPAA, this step doesn't end the limit.